Five linked organizations, one acceptance: a company offering zero data retention to its customers through Claude doesn't repeat the step five times. It picks an organization on the Claude API and accepts there. Each of the others is covered provided that it's set to **Customer use** and isn't HIPAA-ready. The link in question is the one in the Verification Portal, and what's being accepted is the Platform Zero Data Retention terms.